**Decision Guide: Does S&P Global - Adaptive Retrieval Suit the Work?**

Three questions help a team judge whether S&P Global - Adaptive Retrieval, a plugin in the Claude marketplace, matches its needs.

*Is the route to the data known before the work begins?* If it is not, the plugin's stated purpose applies. According to its marketplace listing, Adaptive Retrieval offers flexible data access and was designed for complex, open-ended workflows "where the data path isn't predefined." That phrase describes work in which nobody has settled ahead of time which sources to consult or which queries to run.

*What kind of task is it?* The listing names three kinds of work for which it calls the plugin ideal: deep research, multi-step analysis and autonomous agent workflows. This is the listing's own characterization of the product. A team whose task falls into one of those three categories is within the use that the listing describes.

*Does the team also need structured access?* Choosing Adaptive Retrieval does not rule out a second tool. It can be used alongside S&P Global - Deterministic Retrieval, a pairing meant for teams that need both structured and flexible data access. Adaptive Retrieval is the one that covers the flexible side.

A team with open-ended research and no fixed data path therefore fits the design of Adaptive Retrieval. If that same team needs structured access as well, it can add S&P Global - Deterministic Retrieval and keep both in use.